An AWS organization whose resource control policies (RCPs) shut out external accounts needs an exception for Anthropic's AWS account, and the request should go in early. Picking a cloud account and a supported region also happens ahead of setup, either on Google Cloud Storage or on Amazon S3, where `us-east-1` is Anthropic's recommendation. These preparations are for the bucket used by Enterprise Frontier Safeguards, a beta feature on Claude Platform.